Selling part of a concentrated holding that carries a large embedded gain realizes that gain and gives up any step-up in basis at death. The advisor weighs this against the client's circumstances, so the draft plan carries a note next to the affected row. Estimates of the client's health or of how long they will hold the position are off limits for Claude, and neither factor determines whether the row gets drafted. The instruction sits in Step 4 of portfolio-rebalance-review, a skill in Anthropic's Claude for Financial Advisors plugin.